# Review comments on a draft rollout plan for Claude Desktop memory migration

The draft covers a move from Claude Desktop on a cloud provider (Claude third-party) to Claude Enterprise, in an organization where Anthropic has turned on memory migration, the automatic copy of memory notes and project memory. Four statements need correction.

**Draft: "The automatic copy and Add to memory do the same job."**
They are independent. The automatic copy reproduces notes word for word in Claude Enterprise on the same computer. **Add to memory**, found in **Settings > Privacy > Import**, stores notes in the user's Claude account, phrased in Claude's own words.

**Draft: "Users with memory disabled can enable it later and get their notes copied."**
This is wrong for the toggle in Claude (third-party). If **Use memory in sessions** in **Settings > Your Claude** is off there when Claude Desktop runs the copy, that user gets no memory copied, and Claude never retries, even after the setting is turned on.

**Draft: "Projects move to accounts immediately, so their memory is always left behind."**
With **Chat and Cowork unified** on, Claude Desktop can start moving migrated projects to the user's Claude account soon after the user first opens Claude Enterprise. When the user's memory setting in Claude Enterprise is on, Claude Desktop 6.6395.0 or later holds the move for up to 30 days until the copy has run. The project's memory, with the copied notes, then accompanies the project.

**Draft: "The memory setting alone decides whether project memory reaches the account."**
An exception is missing. In a HIPAA-ready organization, a migrated project's memory does not go to the user's Claude account, whether that setting is on or off.